Pilots at a gliding club ask an assistant about the club's operations manual, usually with long gaps between questions. The developer used prompt caching, which lets repeated prompt content such as the manual be reused across requests, and chose the longer cache lifetime. In her request code, a comment from early summer 2025 read "opt-in header for the long cache, do not remove."

That comment went out of date on August 13, 2025. On that day, Anthropic dropped the beta header requirement for the 1-hour cache duration in prompt caching. From then on, the assistant could use the 1-hour duration without sending a beta header for it, so she could delete that opt-in along with the comment. Claude Platform's "1-hour cache duration" guidance explains the option.